The campaign-plan skill of Anthropic's marketing plugin describes a percentage-of-revenue method, which sizes the marketing budget as a share of company revenue. It gives an industry benchmark of 5-15% of revenue. B2B (business-to-business) companies typically fall at 5-10% and B2C (business-to-consumer) companies at 10-15%. According to the skill, startups and growth-stage companies often invest more, at 15-25% of revenue in marketing.